Survivor conversations are "never sent to the AI tools we build with," William Bondurant said when describing how his crisis support organization designs tools for survivors of sexual violence. The conversations remain in the organization's own environment, and each channel a survivor can use carries end-to-end encryption. Bondurant made these statements as CTO of RAINN (the Rape, Abuse & Incest National Network), whose engineering team uses Claude Code.